**We never created extra workspaces in Claude Console at first, so much of our traffic sits in the default one. Can I report on just that?**

You can. In a Claude Console organization, the default workspace has its own `wrkspc_` ID, the same as any workspace you create. The Usage and Cost Analytics API (beta) puts that ID in `workspace_id` on the default workspace's rows, and you can pass it in `workspace_ids[]` to filter the report. This differs from the legacy Usage and Cost API, which returns `workspace_id: null` for the default workspace. To find the ID, call List Workspaces with `include_default=true`, since the default workspace is otherwise omitted.